Simple questions to a warehouse inventory bot recover from refusals without trouble: a second Claude model steps in and answers. When the bot is partway through a stock lookup driven by the SDK's tool runner, though, the second attempt fails. The developer never knowingly turned on any threading option.

The retries come from client-side fallback, a beta middleware in the Claude SDKs that resends a refused Messages API request to the next model in a list. It has a limitation with message threads: a retry fails when the request continues a thread. The tool runner uses message threads by default, so an app can hit this limitation just by combining the tool runner with the middleware.

The fix is given under message threads in Anthropic's client-side fallback reference. Apply it whenever a client with the middleware sends requests that continue a thread, including those from the tool runner.